CodeWords, a plugin in the Claude marketplace, lets users build, deploy, and run automation workflows and websites directly from conversation, according to its listing. The user's part is to describe what should be automated or built. The listing says CodeWords "handles the rest" and names four jobs: writing the code, connecting the user's services, deploying to the cloud, and scheduling runs.